A team building an internal dashboard for a game studio's dialogue generator wants one row per model attempt, showing tokens in and out. Their requests use server-side fallback, the beta Claude API feature (header `server-side-fallback-2026-07-01`) that retries refused requests on another model.

The rows come from `usage.iterations`. Every entry carries `type`, `model`, `input_tokens`, `output_tokens`, `cache_read_input_tokens` and `cache_creation_input_tokens`. Below, `FALLBACK_MODEL_ID` stands for the model that answered.

```json
{
  "usage": {
    "input_tokens": 412,
    "output_tokens": 264,
    "iterations": [
      {
        "type": "message",
        "model": "claude-fable-5",
        "input_tokens": 535,
        "output_tokens": 0,
        "cache_read_input_tokens": 0,
        "cache_creation_input_tokens": 0
      },
      {
        "type": "fallback_message",
        "model": "FALLBACK_MODEL_ID",
        "input_tokens": 412,
        "output_tokens": 264,
        "cache_read_input_tokens": 0,
        "cache_creation_input_tokens": 0
      }
    ]
  }
}
```

The `message` entry is the declined attempt on `claude-fable-5`, with 535 input tokens and no output. The `fallback_message` entry belongs to the answering model, and its 412 input and 264 output tokens equal the top-level `usage`.